Lowering effort outdid the time-matters sentence and elapsed-time clock on both time and cost savings for a single Claude Opus 5.5 agent, at a higher price in score. On DRACO, a deep-research benchmark, switching from `medium` to `low` shortened the typical task by 84% and took 13.3 points off the score. Staying at `medium` and adding the sentence and clock (a marker like `[elapsed 252s]`) left the agent 9.2 points ahead of `low` on DRACO.